**How to write the browser leg of a Claude Platform OAuth flow in Python**

The browser appears twice in a Claude Platform OAuth (beta) billing approval: once on the way out and once on the way back.

**Outbound.** Your back end first posts to the pushed authorization request (PAR) endpoint, `https://auth.claude.com/v1/oauth/par`. It answers with HTTP 201, `request_uri` and `expires_in`. Redirect the person to the approval page, `https://auth.claude.com/oauth/authorize`, passing `client_id` and `request_uri` and nothing more.

Three values in that PAR request shape the return trip and the connection. `redirect_uri` has to be an exact match for a registered URI, within 2,048 characters. `state` is random, single-use and also limited to 2,048 characters, so store it for later comparison. `scope` is `billing:attribution`, alone or followed by `offline_access`.

**Inbound.** Once the person approves, `auth.claude.com` sends the browser to your `redirect_uri` with `code`, `state` and `iss` in the query. Validate two of them before touching the third:

```python
EXPECTED_ISS = "https://identity.anthropic.com/users"

def read_callback(query, session):
    sent_state = session.pop("oauth_state", None)  # single use
    if sent_state is None or query.get("state") != sent_state:
        raise ValueError("state mismatch")
    if query.get("iss") != EXPECTED_ISS:  # also fails when iss is absent
        raise ValueError("issuer missing or wrong")
    return query["code"]
```

Don't derive the expected issuer from your endpoint configuration: its host is `identity.anthropic.com`, not `auth.claude.com`.

**Afterward.** Exchange the code at `https://auth.claude.com/v1/oauth/token`. Revocation uses `https://auth.claude.com/v1/oauth/revoke`. Requests for user profiles and requests billed to the customer leave this host entirely and go to the Claude API at `https://api.anthropic.com`.